**Q: I'm new to QuickDesign and keep hearing "pass more reference photos." Are there times when I shouldn't?**

There are three, according to the QuickDesign skill's guidance for nano-banana-2 image edits and Seedance 2.0 R2V videos. The first is a pure talking-head clip with no prop, where a person talks at the camera and no product or accessory is in frame. Use only the avatar selfie as `@Image1`, the first reference, because extra references add noise. The second is a generic brand mood reference, since mood belongs in prompt text. The third is having only one good photo of the subject. In that case, don't pad the list with tiny, blurry or partial-body photos, because the skill favors quality over quantity.